**Q: One of our developers uses Claude Code on two laptops. Will the settings download record tell me which machine fetched our settings?**

No, a record doesn't identify the computer. In a Claude Desktop third-party (Desktop 3P) deployment, Anthropic records when Claude Code outside Claude Desktop downloads your organization's settings. It does so while the **Report desktop usage to this organization** switch is on, for members whom you allow to sign in from Claude Code.

Each record contains the member's Claude account ID, your organization's ID and inference provider, the time, the Claude Code version, and fixed labels such as the product name and the plan type. Anthropic keeps a record for 365 days.